"Set up agent tests for this app" is the kind of request that one skill in the Kane CLI Agent Tests plugin is intended to answer. The skill applies only when a user wants agent tests, end-to-end tests or Kane tests set up, scaffolded, planned or written for the repository's app, and reading the repo is where it starts. The plugin lists it as `scaffold-agent-tests`.